Quieter reviews, reviews sized to each change, and faster reviews were what research preview users wanted, according to Anthropic's announcement of October 15, 2026. The same teams told the company that real issues were already being caught ahead of any human reviewer opening the pull request. The product they were describing was Code Review, the Claude Code feature that became generally available with that announcement.